One vague objective that blends everything together is what a science lesson plan must avoid when it states learning targets. The plan gives three separate statements under full names instead. The Crosscutting Concept reads "Students will apply [named concept] to [specific use]", the Disciplinary Core Idea reads "Students will understand that [specific content idea]", and the Science and Engineering Practice reads "Students will [practice verb] to [purpose]". Anthropic's `k12-lesson-plan-creation` skill places them under "Three-dimensional learning targets" in every grade band.